During a test round, a QA tester notices that the customer's screen shows two different codes. She reads one of them to a colleague playing the support agent, and he is told it does not exist.

She has hit what the cobrowse-sdk troubleshooting guide in the Zoom plugin for Claude calls the most common Zoom CoBrowse SDK integration mistake: two PIN values. The PIN is the code an agent uses to join a customer's session. In this failure, the UI shows one PIN from the backend or session record and another from the SDK event, and the agent gets `Pin not found` or `Cobrowse code not found`.

The guide's fix is to treat `session.on("pincode_updated")` as the authoritative support PIN and to display exactly one primary PIN in the UI. Her bug report quotes the error message and asks the developers to remove the second value.